The session viewer is a Claude Managed Agents feature with two parts: a viewer for sessions in the Claude Console, and usage totals for each session. Together they answer two questions about an agent, namely what it did and what it used. The usage totals are reported per session.